**Period limit and error paths in `get_forecast`**

`get_forecast`, in the Ruby version of the Model Context Protocol (MCP) weather server tutorial, keeps only the next 5 forecast periods by calling `.first(5)`. It returns `error_response`, the tutorial's helper for a result marked as an error, in three cases: the points lookup yields no forecast URL, the detailed forecast cannot be fetched, or no periods are available. `make_nws_request` is the helper that queries the National Weather Service.

```ruby
return error_response("Unable to fetch forecast data for this location.") unless forecast_url

forecast_data = make_nws_request(forecast_url)
return error_response("Unable to fetch detailed forecast.") unless forecast_data.is_a?(Hash)

periods = (forecast_data.dig("properties", "periods") || []).first(5)
return error_response("No forecast periods available.") if periods.empty?
```